A deployment pipeline for a veterinary-clinic scheduling product is supposed to confirm that the team's AWS KMS key is on record with Claude Platform on AWS before each rollout. The script pastes the raw key ARN into the URL, and its role's permissions point at a workspace ARN.

Both choices need fixing. In the external key routes, `{id}` is the KMS key ARN in URL-encoded form. The encryption key IAM actions are also account-scoped: a workspace ARN has no effect on them, so the statement must use `Resource: "*"`.

The actions, all prefixed `aws-external-anthropic`, map this way. `RegisterKey` covers `POST /v1/organizations/external_keys` and `ListKeys` covers `GET` on that path. On `/v1/organizations/external_keys/{id}`, `GetKey` covers `GET`, `UpdateKey` covers `POST`, and `DisableKey` covers `DELETE`. The pipeline's check needs only `GetKey` or `ListKeys`.